A consultant's client insists on running its shopping assistant on an earlier Claude model. He wants to know what the host does differently in that case, and how a turn comes to an end.

The README of `shopping_agent_sdk`, the Claude Agent SDK runtime in Anthropic's `anthropics/commerce-agents` repository, lists two differences from the Messages API runtime, referring to "earlier models" without naming versions. First, earlier models are grounded by the host: `run_turn`, the function that sends a message and collects the result, runs the reads that the grounding rules call for and appends the results to the message. The terms rule stays a prompt rule. Second, turn close is a hook. On an earlier model, a post-tool-batch hook ends the turn on its chips; on an older CLI, the model writes a closing line instead.